**The "no commentary" lever**

"No commentary" is a latency lever for agents on the Claude API: a system prompt instruction not to narrate between tool calls. The November 2026 latency cookbook words it this way: "Write no text outside your tool calls: no plans, notes, summaries or explanations. Nobody reads that text, and the customer waits while you write it." On Claude Opus 5.5 at medium effort, it changed neither p50 nor p90 latency significantly in the cookbook's eval. Check accuracy on each model you run it with, because commentary can help keep a model on track on long-horizon tasks.